A sports media site runs two Claude jobs: live match commentary on Claude Opus 5.5, sped up for match days, and article tagging on Claude Haiku 5.5, where some prompts are short and others very long. Its cost report applies one flat rate card per model and is wrong for both.

Check `usage.speed` on each commentary response. When it is `"fast"`, the request ran in fast mode and takes the fast mode rates. Fast mode is set with `speed: "fast"` on Claude Fable 5.2 or Claude Opus 5.5 and costs twice the standard token prices.

For tagging, long context pricing applies: each Claude Haiku 5.5 request is priced at the rates for its own prompt length. Count cache reads and cache writes in that length, along with uncached input.